"Agent Notes App in Contact Center" is the first scenario in the contact-center skill of the Zoom plugin, a partner-built plugin in Anthropic's knowledge-work-plugins repository. Its goal is for an agent's notes to follow engagement context switching in Zoom Contact Center. The flow opens with three steps: call `config` on the Zoom Apps SDK with engagement capabilities, load `getEngagementContext` and `getEngagementStatus`, and store the notes by `engagementId`, the identifier of the engagement they belong to.